**Q: I'm looping over `query()` in the TypeScript Agent SDK. How do I recognize the message that describes the session setup?**

Look for `SDKSystemMessage`, the system initialization message in `@anthropic-ai/claude-agent-sdk`. Two fields identify it: `type` is `"system"` and `subtype` is `"init"`. Check both, because `type: "system"` is also used by `SDKCompactBoundaryMessage`, whose subtype is `"compact_boundary"`.

```typescript
import { query } from "@anthropic-ai/claude-agent-sdk";

for await (const message of query({ prompt: "Hello" })) {
  if (message.type === "system" && message.subtype === "init") {
    console.log(message.session_id, message.model, message.cwd);
  }
}
```

Once you have matched it, you can read details such as the session ID, the model, the working directory and the tool list from that message.